**Picking up a session that was paused while you were away (Managed Agents, Ruby SDK)**

A laptop sleeps, the connection drops, and a Ruby client for Claude Managed Agents has to rejoin its session. Two problems follow: events must not be processed twice, and a tool call may have paused during the gap.

Duplicates are handled by ordering. The client opens the live stream, which buffers while the history is paged into a `Set` of IDs, and then reads the stream with known IDs filtered out.

```ruby
require "set"

stream = client.beta.sessions.events.stream_events(session.id)

seen_event_ids = Set.new
client.beta.sessions.events.list(session.id).auto_paging_each { |past| seen_event_ids << past.id }

stream.each do |event|
  next if seen_event_ids.include?(event.id)
  seen_event_ids << event.id
  case event.type
  in :"session.status_idle"
    break unless event.stop_reason.type == :requires_action
  else
    # message and tool-call handling goes in further branches
  end
end
```

Paused calls need more than this skeleton. A tool call has `evaluated_permission` of `:ask` under the `always_ask` permission policy, or under `auto` when no determination was reached. If such a call sits in the history with no confirmation and no result, the filter above would skip its ID, so the client has to find it while paging and answer it. The answer is a `user.tool_confirmation` whose `tool_use_id` is the paused event's `id` and whose `result` is `"allow"` or `"deny"`; a run that nobody is watching gets `"deny"`.

The idle branch follows from the same concern. Stop reason `requires_action` marks a session that is waiting on the client and has not finished, so the loop stays open. Replies to live calls are sent at each call's own event, not from the idle branch.